### Two separate checks before a tool touches the disk

Before a Python application on the Claude API writes a file on Claude's behalf, it has two questions to answer. The first asks whether the tool input has the required fields with the right types, and schema validation settles that. The second asks whether the destination is somewhere the application permits, and schema validation cannot settle it. Because the destination arrives as the model-supplied `path` argument, it is treated as untrusted output and confined to a project root directory, such as `Path.cwd().resolve()`, ahead of any write.